**Q: I pasted my provider's resource name into Claude Tag's Connect a Google Cloud identity dialog and it won't take it. The provider definitely exists. What am I missing?**

The rejection is about format: what you entered doesn't match the form that the field describes. This applies to both **Workload identity provider** and **Service account to act as**. There are two usual causes. The first is a resource name built with the project ID where the project number belongs, so check that part of your provider value and swap in the number. The second is naming a default service account. If that's the field being rejected, use a service account you created for Claude instead of a default one.